Two weeks before a release, Daniel, a product marketer, can't remember whether the team agreed to move the date or only talked about moving it. Three people give him three different answers.

If his meetings were recorded with TwinMind, the AI meeting memory app that transcribes meetings automatically, he can settle it through Claude. The TwinMind connector lets Claude search his meeting notes and summaries. He types a plain question such as "What did we decide about the Q4 launch?" and Claude searches what TwinMind captured. The answer is grounded in his actual conversations, which is the point for Daniel: he needs what was said in the meetings he attended, and the connector gives Claude access to those notes and summaries.